**`network.ambiguousRequestTarget` in srt**

`network.ambiguousRequestTarget` sets how the Anthropic Sandbox Runtime (srt) treats an ambiguous request target: one that names a different path once normalised than as the client spelled it. Normalising resolves dot segments and `%2e`, reads `\` in the path as `/`, and collapses a run of leading slashes to one. Upstreams read such spellings differently, so a policy that judged one reading can be got around through another. The default, `"refuse"`, answers 400 with `X-Proxy-Error: ambiguous-request-target` before `filterRequest` is asked, forwards nothing and records a violation.